A new hire at a design studio saw Claude Fable 5.1 in his personal Claude Max account but couldn't find it when signed in to the studio's Team plan. His apps were up to date, so the likely cause is an organization setting. On Team and Enterprise plans, an owner decides which models members can use. Claude Fable 5.2, Fable 5.1, or Fable 5 can therefore be missing simply because the organization hasn't enabled that model.

His next step is to ask an owner of the studio's plan to make Fable 5.1 available. On a standard Team seat it would then run on usage credits, which pay for usage beyond the plan, while a premium seat includes it for up to 50% of the weekly usage limits.